Email and SMS performance, measured in opens, clicks, conversions and revenue across campaigns, flows and lists, is analyzed in the Windsor.ai for E-commerce plugin for Claude by the `klaviyo` skill, which also manages Klaviyo flows. Shopping results per product, including impressions, clicks and click-through rate (CTR), along with the product feed and updates to Google Merchant Center products, fall to the `google-merchant-center` skill.